**Can I put `user:pass@` in `bootstrapUrl` so people skip signing in?**

*Our bootstrap endpoint just needs a shared token. I planned on embedding credentials in the URL that Claude Desktop fetches.*

Use `bootstrapHeaders` instead of embedding `user:pass@`. Available since Claude Desktop 1.32885.1, it is an object of header name → value, and those HTTP headers are sent on every bootstrap config fetch:

```json
{
  "bootstrapUrl": "https://config.example.com/bootstrap",
  "bootstrapHeaders": { "Authorization": "Bearer YOUR_TOKEN" }
}
```

If `bootstrapOidc` is unset, the app treats the headers as sufficient authentication and requires no per-user sign-in for the bootstrap fetch. Header values are masked in diagnostics and telemetry. The key is MDM only, so set it in an MDM profile or the local configuration file.